One attachment can cover a Slack workspace along with its channels, and public channels are included in that reach. This happens when a Claude Tag Bundle (a named set of access for Claude) is attached at workspace level. Get the workspace's `slws_` ID from List Slack Workspaces, then create a target of type `slack_workspace` with the Python SDK. Only Claude Enterprise organizations can use this beta Claude Tag API.

```python
client = anthropic.Anthropic()

workspace_target = client.beta.organization.claude_tag.bundles.targets.create(
    "capp_011CZkZjLP1cWxj5EtMmdgbq",
    target={
        "type": "slack_workspace",
        "slack_workspace_id": "slws_011CZkZnWa7xPc3uJfZe5LgT",
    },
)
```